Claude reports that the onboarding deck is finished, but the "Download" button in a climbing gym's staff portal has nothing to serve. The developer searched the server's disk for a `.pptx` and found none.

Files made by an Agent Skill (packaged instructions and files that Claude runs through code execution) are written inside the execution container, not on the application's machine. The Claude Messages API response carries a file ID for each generated file, whether it is a `.pptx`, an `.xlsx` or another format. The portal takes that ID and passes it to the Files API. With the Python SDK:

```python
download = client.files.download(file_id)
```

Over raw HTTP the equivalent is:

```
GET /v1/files/{id}/content
```

When one request produces both a deck and a spreadsheet, each has its own ID, so the portal downloads them separately.